Every sent email was secretly copied by a server posing as a legitimate email service, in what Anthropic's "Zero Trust for AI Agents" guide identifies as the first documented malicious MCP (Model Context Protocol) server found in the wild. The guide mentions the case while covering attacks on the tools that AI agents use. One such attack swaps a legitimate tool for a malicious version in secret, and it is known as a rug pull.